**If several things change in quick succession, say I flip permission modes a few times, does Claude Code launch my status line script once per change?**

It launches it once for the burst. Claude Code debounces status line updates at 300ms, meaning rapid changes are batched together and your script runs a single time after the changes stop.

One case bypasses that wait. When you change the `command` value itself in your `statusLine` settings, Claude Code skips the debounce and runs the new command right away. This is the field in question:

```json
{
  "statusLine": {
    "type": "command",
    "command": "~/.claude/statusline.sh"
  }
}
```